**Managed `PreToolUse` hooks and Claude Code mods**

`PreToolUse` hooks from managed settings run at the very start of a tool call in Claude Code, before the first mod's `tool.call` hook. A `tool.call` hook is the function a mod registers to handle each tool Claude is about to use. If a managed `PreToolUse` hook blocks the call, the chain of mods never starts for it: not one mod's `tool.call` hook runs for that call. This position belongs only to managed settings; `PreToolUse` hooks from other settings files run later.